# Code review: sending scanned pages to Claude Opus 5.6

A pull request added this Python SDK code to find inconsistencies between scanned report pages. `pages` is a list of base64-encoded PNG strings.

```python
client = anthropic.Anthropic()
for data in pages:
    message = client.messages.create(
        model="claude-opus-5-6",
        max_tokens=1024,
        messages=[{"role": "user", "content": [
            {"type": "image", "source": {"type": "base64", "media_type": "image/png", "data": data}},
            {"type": "text", "text": "Does this page contradict the others?"},
        ]}],
    )
```

**Comment 1: the pages never meet.** Each call contains one page, so there is nothing to compare it with. A Claude API request accepts multiple `image` blocks, and Claude Opus 5.6 analyzes them jointly. Page sequences, comparisons and questions about differences all suit this pattern.

**Comment 2: name the pages.** Once they share a request, precede each with a short text label such as `Image 1:` or `Image 2:`. The prompt and any follow-up turn can then point to a page by name. The question goes after the last image.

```python
content = []
for number, data in enumerate(pages, start=1):
    content.append({"type": "text", "text": f"Image {number}:"})
    content.append({
        "type": "image",
        "source": {"type": "base64", "media_type": "image/png", "data": data},
    })
content.append({"type": "text", "text": "Do any of these pages contradict Image 1?"})

message = client.messages.create(
    model="claude-opus-5-6",
    max_tokens=1024,
    messages=[{"role": "user", "content": content}],
)
```

**Comment 3: guard the length of `pages`.** The API allows 100 images per request for models with a 200k-token context window and 600 for all other models. Reports longer than 20 pages also bring in a stricter per-image dimension limit. Scaling each scan so that neither dimension passes 3,000 px keeps such requests under that limit on all platforms.